Agent Approval Check, a GitHub Action in anthropics/claude-code-action, includes a sibling-PR guard because GitHub commit statuses attach to a SHA, not to a pull request. The action refuses to post a status on a PR whose base branch isn't in `protected_bases`, an input that defaults to the repository's default branch. It also withholds `success` while another open PR to a protected base shares the same head commit. Without this, a green status on one PR would also unblock the other.